**Why is my project's `spinnerTipsOverride` label ignored?**

*Question:* I put a `label` and some tip objects under `spinnerTipsOverride` in the repo's `.claude/settings.json`. Only my plain string tips show up. Is Claude Code broken?

*Answer:* That's expected. The key, which adds custom spinner tips, is allowed in any settings file, but from project and local settings Claude Code reads nothing except plain string tips. Tip objects, `tipsFile`, `label`, and `excludeDefault` are honored from three places: user settings, the `--settings` flag, and managed settings. Move those fields to one of them. Check your version too: tip objects, `tipsFile`, `label`, and the rule limiting project and local settings to plain strings all require Claude Code v2.1.247 or later.